**In testing, one of my Claude message threads was still alive after 40 minutes idle. Can I design around that?**

No. For message threads (Messages API beta, header `message-threads-2026-08-12`), the API picks how long to keep the thread each time it stores a response, and you have no way to set that time. The figure to plan on is 5 minutes after the last stored response. The API might choose a longer time, up to 1 hour at most, but that choice can differ from one response to the next, so your 40-minute result may not repeat. A thread can also end before 5 minutes have passed. Whenever a continue request returns `thread_not_found`, replay the full conversation in a new create request.